**Q: I'm a marketer, not a technical person, and our brand material all lives in Frontify. If we add the Frontify plugin to Claude, do I have to learn some search syntax to find things? And can it make anything new, or only look things up?**

A: You ask in plain language. According to its listing in the Claude marketplace, the Frontify plugin lets you search brand guidelines, assets and templates by asking in ordinary words. It does more than look things up, too: the listing says you can generate on-brand creative, with approved templates as the starting point. So the plugin covers both finding existing brand material in Frontify and producing creative from templates that have been approved.